**A Claude reply in my Rust chat app has a `fallback` block in the middle. Can I append the whole message to the history unchanged?**

Clean it first. With server-side refusal fallbacks (beta `server-side-fallback-2026-07-01`) in the Claude API Rust SDK, you can identify that block with `block.kind() == "fallback"`. Any thinking and tool calls positioned before it came from the model that refused.

Handle the response in this order:

1. Find the `fallback` block in `message.content`.
2. Remove the thinking and tool calls that come before it.
3. Leave the `fallback` block itself in place.
4. Only then call `add_message()` to continue the conversation, or `tool_uses()` to collect tool calls.

Doing the removal before `tool_uses()` keeps the refusing model's tool calls out of the ones you run.